Ibrahim schedules roofing crews and copies forecasts from a website into Claude for Desktop every morning. His nephew offers to automate it in TypeScript but asks where the data should come from and what each request must carry.

The TypeScript Model Context Protocol (MCP) weather server quickstart answers both questions. An MCP server exposes tools that the model can call, here `get_alerts` and `get_forecast`, and this one draws on the National Weather Service (NWS) API. Two constants sit near the top of `src/index.ts`:

```typescript
const NWS_API_BASE = "https://api.weather.gov";
const USER_AGENT = "weather-app/1.0";
```

The server's request helper sends two headers with its calls:

```typescript
const headers = {
  "User-Agent": USER_AGENT,
  Accept: "application/geo+json",
};
```

So requests identify themselves as `weather-app/1.0` and ask for `application/geo+json`. The project needs Node.js 24 or higher and the TypeScript MCP SDK 2.0.0 or higher.